**Following the usual self-hosted sandbox steps for Managed Agents, and I'm stuck at the environment key. I'm on Claude Models on Google Cloud (Anthropic managed). What am I missing?**

That step doesn't apply to your platform. On Claude Models on Google Cloud (Anthropic managed), the standard environment-key steps aren't used, and the pre-built workers aren't either. The `ant` CLI's `ant beta:worker` command is likewise unsupported there. You can still run self-hosted workers, but you write them yourself.

A second gap matters for your design: MCP tunnels aren't available for Managed Agents on this platform. Managed Agents itself does work, through the platform's Google Cloud SDK client, such as the beta `AnthropicGoogleCloud` in Python or TypeScript.